A policy can't be redrafted against a regulation without the regulation's wording, and that wording can arrive by three routes. A user may paste it, in which case it is labelled `[user provided]`. It may be fetched, with a provenance tag recording where it came from. Or it may come in as `policy-diff` output, which already holds the rule in extracted and tagged form. Those are the rule-text inputs accepted by `/regulatory-legal:policy-redraft`, the policy redrafting skill in Anthropic's claude-for-legal repository.